**Where does the SMTP password go for self-hosted Claude Managed Agents? And what if our relay has no login at all?**

Set the password in the server's environment as `CMA_MAIL__PASSWORD`, with two underscores before `PASSWORD`. It is an environment-only setting, so it isn't written in the settings file beside `mail.username`. On Docker Compose it goes in `.env`. On Kubernetes it goes in the `cma-server-keys` Secret, or in the Secret named by `server.secretName` if that value is set.

For an SMTP server that needs no sign-in, remove `username` from the `mail` settings and set no password. The two values work as a pair: set both or neither, since a self-hosted Claude Managed Agents server with only one of them can't send email.